**For a Claude Science purge on Windows, aren't `--quiet` and `--yes` interchangeable?**

They aren't. In version 0.1.73 and later of the now-closed Claude Science desktop app, either flag lets `claude-science uninstall --purge` skip the typed `yes`, but the results can differ. Consider this command:

```
claude-science uninstall --purge --quiet
```

With `--quiet` and no `--yes`, the default data folder (`%USERPROFILE%\.claude-science\`) is kept if the member's data directory is outside it, whereas a purge in those versions otherwise deletes that folder and everything in it. Older installs add another difference: versions earlier than 0.1.73 reject `--yes` and then remove nothing. Since `--purge` permanently deletes member data, confirm the version before scripting either flag.